To replace a key-per-organization setup with one admin key that covers everything under a parent organization, confirm two things. First, the parent includes a Claude Enterprise organization. Second, it has enrolled in Centralized Management. Both must hold. The key is then created, and later deleted, under **Identity and access** on the API keys page of admin.claude.com (https://admin.claude.com/api-keys).